**Q: Checking my understanding: in TikTok Ads Optimizer - Automations.app, the action plan skill works from findings that have already been verified, right?**

Yes. The listing for this Claude marketplace plugin describes the input of `tiktok-ads-action-plan` as verified TikTok campaign findings. The skill turns those findings into two things: an evidence-backed optimization plan and a review checklist. Like the other agent skills in TikTok Ads Optimizer - Automations.app, 11 in total, it is read-only. Its role differs from that of `tiktok-ads-account-audit` in the same plugin, which audits campaign performance and isolates bottlenecks, whereas `tiktok-ads-action-plan` converts verified findings into a plan and checklist.